Prompts and responses go unstored by Anthropic after the API response comes back, unless keeping them is needed to comply with law or combat misuse. Real-time safeguards run, while automated safety monitoring for misuse patterns across requests does not. That combination is called Legacy ZDR. It differs from Enterprise Frontier Safeguards (EFS, in beta), which is also Zero Data Retention (ZDR) but includes automated monitoring of data stored in your cloud account.